Hana administers cloud permissions at a university research lab. A colleague wants Terraform to manage the lab's Claude workspace on AWS and has asked her for access, and she has to decide how much to grant.

The documentation for the Anthropic Terraform provider gives two instructions for Claude Platform on AWS, which is selected with `platform = "aws"`. First, use an IAM role limited to the workspaces and actions that the configuration needs. Second, allow the action `aws-external-anthropic:ListModels`. The provider needs that permission in order to check `workspace_id`, the argument holding the `wrkspc_...` ID of the existing workspace to manage.

So Hana lists the workspaces and actions that her colleague's configuration touches, restricts the role to those, and adds `aws-external-anthropic:ListModels` so the workspace check can run.